**Honestly, I worry that AI writing help is just about finishing faster. Does the CEO of Lex see it that way?**

Speed is only part of his view. Nathan Baschez, founder and CEO of the AI-powered writing platform Lex, said in Anthropic's case study that "AI can help you agonize less while writing, getting work done faster." He then added: "But it can also push you to think more deeply about your content." He closed with a prediction about Claude, the AI that Lex uses, saying that by facilitating fluid revisions and offering diverse perspectives, it "will ultimately help create better writing for everyone." That last statement is his forecast.